No agent ID or environment ID has to be copied into `.env` when setting up the Linear × Claude Managed Agents bridge from `anthropics/claude-quickstarts`. The developer first authenticates with Anthropic, by running `ant auth login` or by exporting `ANTHROPIC_API_KEY`. Running `ant apply agents environments` next creates both resources and saves their IDs. When the bridge starts, it picks the IDs up from the file that this command wrote, `claude-lock.json`.